A community radio station feeds listener emails to Claude Sonnet 5 one at a time, and each request resends the sorting rules plus everything handled so far. The volunteer developer sees costs climb and considers dropping earlier emails. Prompt caching fits first, because repeated context is then read from the cache and cost falls without touching quality. Anthropic ran a comparable job, triage of 20 issues, on Claude Sonnet 5 with caching off and with caching on, three runs each, on August 19, 2026. `max_tokens` was 700 and no thinking option was set. The average session cost $3.36 USD without caching and $0.57 USD with it, a saving of 83%. The developer can run the same off-and-on comparison on the email queue and price both from each response's `usage` fields.